**Checklist: three checks before you submit an MCP server as a Claude connector**

Connector errors appear in Claude, on claude.ai or in the desktop app, when a person connects and signs in or when Claude later calls one of your tools. You normally meet them while testing your MCP server as a custom connector before submission. Users of the listed connector get the same messages, so it pays to clear the common causes during testing.

**1. Does the hostname resolve publicly?** From a machine outside your network, run the command below, or use a public DNS lookup service instead.

```bash
dig +short your-server.example.com
```

The check passes only when every address in the output is globally routable.

**2. Is the URL the one your server listens on?** Request the headers of the MCP path:

```bash
curl -sI https://your-server.example.com/your-mcp-path
```

Read the status and the `Location` header. A `3xx` status that points to a different host means you should register that target instead. Apex-to-`www.` canonicalization, geographic or region routing, and redirects from a vanity domain to a CDN are the usual sources.

**3. Does the edge let Claude in?** Correct DNS isn't enough if a CDN, a web application firewall (WAF), a bot-management rule or a rate limiter stops the request ahead of your application. Make a Connect attempt in Claude, then look through the edge or CDN logs for `403` or `429` responses that your application didn't generate.

Once all three pass, connect, sign in and have Claude call a tool in a conversation, so that both moments of failure have been exercised.